Rosa runs a small catering business and wants Claude to work through a stack of supplier invoices step by step. A friend told her to pick a second option in the message box, yet she sees no choice at all. The option she wants is Claude Cowork, where you describe an outcome and Claude carries out the steps. On accounts with the legacy setup, the message box shows **Chat** and **Cowork** separately, but both can be hidden in cases such as these: the account has Chat and Cowork combined, incognito is on, the organization has turned Cowork off, or **Cowork in the cloud** is off for her, which affects web and mobile on Team and Enterprise plans. Rosa can check these four causes one by one to find which applies to her.